MCP tunnels have a flat "No" on Claude Models on Google Cloud (Anthropic managed). This Google Cloud platform, operated by Anthropic, generally matches the first-party Claude API in features, and MCP tunnels are one of its listed exceptions. The status is neither beta nor unconfirmed. It means not supported, so an application built around MCP tunnels cannot use them there and needs a different approach.